**Two runs and one metric settle the question**

An application with mixed traffic may not look clearly like a good or a poor candidate for calling tools from code. The answer comes from measurement: record billed input tokens on a representative sample with `allowed_callers` omitted, which keeps tools direct-only, and again with it set. Doing this ahead of any broad rollout shows whether programmatic tool calling, the Claude API feature that needs code execution version `code_execution_20260120` or later, helps that workload.